**Q: File-editing agent on Claude. Can it just write changes straight to a file, or does it need a read step?**

It needs the read step. The pattern is called "reading before writing", and you should always follow it when building a Claude agent that performs file operations. Before Claude modifies any file, it has to read that file and understand what it currently contains. The rule can sound too obvious to state, but it is one case of environment inspection, the broader principle that Claude cannot see its environment unless it is given a way to observe it. Give the agent a means of reading files, and make reading the current contents come ahead of every modification.